An open-source Python wrapper for the Claude Messages API attaches a fixed set of beta headers to every call. A bug report arrives: for one user, each request returns a 400 error, while the same code runs fine for the maintainer. The reporter mentions that the account belongs to a HIPAA-enabled organization.

Among the wrapper's defaults is `thinking-display-titles-2026-12-01`, the beta header for thinking titles. Thinking titles aren't HIPAA eligible, so a request that carries this header from a HIPAA-enabled organization is rejected with a 400 error.

The fix is to make the header optional and leave it out for those organizations. Turning off thinking with `thinking.type` is a separate matter and is HIPAA eligible, so the wrapper can still offer that setting to them on models that support it.